Writing, debugging and deploying data pipelines and applications is the work that Snowflake's Claude Marketplace listing groups under AI-assisted development. For these tasks the listing points to a schema-aware coding assistant that is built for the customer's own Snowflake environment and that runs on Claude. The name of that assistant is Snowflake CoCo.